A materials chemist has had Claude clean her instrument data, write a fitting script, and run it, all through Claude Science, the research toolset available in Claude. She would like a second pass over that work, but her labmates are away at a conference and nobody is free to look.

Claude Science has a feature for this, called the Reviewer. Running the Reviewer has Claude check its own work. Timing matters: the Reviewer is used after Claude has run code with Claude Science, so her chat, where the fitting script has already run, is at the right stage. She starts it from the chat's activity panel. The check is performed by Claude, and Claude can make mistakes, so she should still examine the results herself before relying on them in her research, a publication, or a decision.